The delete-and-rerun-setup procedure, titled "Replace the CA that setup created", gives a Claude Enterprise MCP tunnel a new certificate authority (CA) by removing the stored one and running the setup component again. It is valid only for an install that was deployed with no certificate supplied. Helm values containing `caSecret` or `serverCertSecret` rule it out and call for another procedure. Carry out its steps in the cluster, or on the first host for Docker Compose.